MCP tunnels, the claude.ai feature that turns a private Model Context Protocol (MCP) server into a custom connector, come with a single plan: Claude Enterprise. No other claude.ai plan includes them. The Enterprise plan carries its own exception, because tunnels are unavailable under some compliance configurations. The HIPAA configuration is one example of these. An eligible organization can use tunnels only after it gets access to them from Anthropic.